A systems administrator who uses a screen reader configures most of her command-line tools through environment variables, the named values that a shell passes to the programs it starts. She has begun using Claude Code and asks whether she can get output that suits her screen reader in the same manner, while still typing the plain `claude` command.

She can. Setting the environment variable `CLAUDE_AX_SCREEN_READER` to `1` turns on Claude Code's screen reader mode:

```
CLAUDE_AX_SCREEN_READER=1
```

With the mode on, the Claude Code CLI renders its interface as plain text, which lets her follow what Claude is doing without a terminal layout in the way. The mode is opt-in, and this variable is one of three ways to opt in, alongside the `--ax-screen-reader` flag and the `"axScreenReader": true` setting.